`client.beta().sessions().events().list(session.id())` lists the events of a Claude Managed Agents session in the Anthropic Java SDK. Chaining `autoPager()` makes the result iterable in a `for` loop, which is how a client polls a session instead of streaming it. Each event reports its type through `event.type()`.

```java
for (var event : client.beta().sessions().events().list(session.id()).autoPager()) {
    System.out.println(event.type() + ": " + event);
}
```

The loop prints one entry per event, with the type followed by the event itself.